**Where spans from your tool code land**

Spans started by a tool's own code nest beneath the tool span that the Anthropic SDK emits for it. That tool span in turn attaches to whatever OpenTelemetry span the application has current when the tool begins, and it stands parentless if nothing is current. For tools executed through the Messages tool runner, the current span, and therefore the parent, is `anthropic.messages.tool_runner`.